# Worked example: tracking down a plugin skill in the Python Claude Agent SDK

A developer has a plugin called `my-plugin` containing a skill named `greet`, and the skill isn't working. The quickest view of what a session has available is the init message, a `SystemMessage` with subtype `init`. The developer prints two of its lists:

```python
import asyncio
from claude_agent_sdk import ClaudeAgentOptions, SystemMessage, query


async def main():
    options = ClaudeAgentOptions(
        plugins=[{"type": "local", "path": "./my-plugin"}]
    )
    async for message in query(prompt="Hello", options=options):
        if isinstance(message, SystemMessage) and message.subtype == "init":
            print(f"Loaded plugins: {message.data.get('plugins')}")
            print(f"Available skills: {message.data.get('skills')}")


asyncio.run(main())
```

The first line of output decides where to look. Had the plugin been absent from `plugins`, the next move would have been to read the init message's `plugin_errors` field, which explains why a plugin failed to load. Here the plugin is listed, so the developer turns to `skills`, where a loaded plugin skill should show up under its plugin's namespace. It isn't there.

That points to the files. The plugin has `SKILL.md` sitting directly inside `skills/`, but every skill needs a subdirectory of its own that holds its `SKILL.md`. The developer moves the file:

```text
my-plugin/
└── skills/
    └── greet/
        └── SKILL.md
```

After another run, the developer checks the `skills` list again to confirm that the skill appears with the correct namespace. One fix remains in the calling code, which had been sending `/greet`. Plugin skills are invoked as `/plugin-name:skill-name`, so the prompt becomes `/my-plugin:greet`.